# Worked Example: A Slack Announcement Built with the slack-messaging Skill

Suppose a user asks Claude to tell a team that the weekly planning meeting has moved. The slack-messaging skill from the partner-built Slack plugin in anthropics/knowledge-work-plugins guides each choice.

Placement comes first. An announcement goes in the channel itself and not in a thread, as does a new topic or a question for the whole group. Threads are for responses to a specific message.

Tone follows from the channel. The skill notes that `#general` is usually more formal than `#random`, so a post to `#general` would normally use the more formal register. For structure, announcements run in three parts: context, key info, call to action.

```
The weekly planning meeting moves to *Thursday*.

What changes:
- The meeting day
- The agenda deadline, now *Wednesday*
- The host, now <@U123456>

*Post your agenda items* in <#C123456>.
```

The opening line gives the context and the main point together. The skill asks for the most important information up front because many people read Slack on mobile or in notifications, where only the first line shows.

The draft stays within the target of 1-3 short paragraphs, with blank lines between distinct thoughts; long content would be a reason to consider a Canvas, a formatted Slack document. Three changes become a bulleted list, since anything with 3+ items should be one. The date, the deadline and the action item are bold so that they stand out when scanning, and names get the same treatment when typed out.

Both mentions use Slack's mrkdwn markup: `<@U123456>` holds a user ID and `<#C123456>` holds a channel ID. Those IDs are examples.